**Reading the Zomato MCP server's tools against its stated features**

The Zomato MCP server connects Zomato's food ordering to Claude. Its Claude marketplace listing describes what users can do and names 11 tools, the individual operations that the server offers. The listing gives only the tool names, so the grouping below rests on the names themselves.

| Stage | What the listing says users can do | Tools whose names match |
|---|---|---|
| Finding a restaurant | Discover nearby restaurants based on their taste | `get_restaurants_for_keyword` |
| Reading a menu | Browse menus with up-to-date pricing and ratings | `get_restaurant_menu_by_categories`, `get_menu_items_listing` |
| Assembling an order | Build a cart in seconds | `create_cart`, `get_cart_offers` |
| Ordering | Place orders | `checkout_cart` |
| Waiting for food | Track deliveries in real time | `get_order_tracking_info` |

Seven tools fit those stages. The remaining four have names that concern the user's own details and past activity: `get_saved_addresses_for_user`, `get_order_history`, `bind_user_number` and `bind_user_number_verify_code`.

One stated feature has no tool named after it. The listing says that users can pay securely with QR codes, but none of the 11 names mentions payment or QR codes, and the listing does not say which tool handles that step. It does say that placing the order, following the delivery and paying all take place within one conversation with Claude.